**Subagents in Claude Code**

Subagents offload work to an isolated context. Each one runs its own loop apart from the main Claude Code session and returns a summary. A subagent starts on demand, when you or Claude spawns one for a task. Its fresh context includes the agent's own system prompt, the full content of skills listed in its `skills:` field, and whatever the lead agent passes in the prompt. CLAUDE.md and git status normally load too, but the built-in Explore and Plan agents start with neither.